Signature and date fields commonly put the label under a line, and in that case the text belongs above the line, spanning its whole width. The same placement holds when the label comes before the line, as in `Email: _______________________`. If the label is above the line, the entry area runs from the label's bottom down to the line at full line width. If the label is inside a box, the area begins to its right and reaches the box edge. These rules for non-fillable PDF forms come from FORMS.md in the research-agent pdf skill of anthropics/claude-agent-sdk-demos.